After copying logic from a TypeScript prototype, a Java developer at a car-rental company writes `e.type` in a catch block and finds that it isn't how the Java SDK works. The service drafts replies to damage disputes with the Claude API, and the developer wants to log what kind of failure occurred by name.

In the Claude API Java SDK, the API error type string comes from a method, `.errorType()`. It gives names such as `"rate_limit_error"` or `"authentication_error"`, which lets code classify errors without looking at the status code.

```java
try {
    // call the Claude API
} catch (AnthropicServiceException e) {
    System.out.println(e.errorType());
}
```

`AnthropicServiceException` is the base class in `com.anthropic.errors`. More specific clauses, such as `NotFoundException` and `RateLimitException`, belong above it in the chain. The `.type` property from the prototype applies to the Python, TypeScript, Ruby and PHP SDKs.